**Optional fields of a Claude Code prompt hook**

A Claude Code hook with `type: "prompt"` accepts three optional fields. `model` names the model that performs the evaluation and defaults to the one Claude Code uses for background functionality. `timeout` is measured in seconds and defaults to 30. `continueOnBlock` defaults to `false`; on the events it applies to, setting it to `true` feeds the reason from an `ok: false` response back to Claude and continues instead of ending the turn.

```json
{
  "type": "prompt",
  "prompt": "Block any Bash command that reads .env files",
  "timeout": 30,
  "continueOnBlock": true
}
```